**A hard boundary on SSH access needs network controls**

Stopping a device from reaching a server over SSH is a job for network controls. An SSH connection that a user opens from a terminal isn't subject to the host list that an administrator sets in Claude Desktop on third-party (3P), because that list governs only Claude Desktop's own connections for SSH remote sessions, available from version 1.40609.0. The list in question is `sshHostAllowlist`, and it shouldn't be relied on where a hard boundary is required.